The developer of a restaurant reservation chatbot has spent an hour in Google Cloud settings looking for a switch that lets his Cloud Run service receive signed proof of its identity. He needs that proof to sign in to the Claude API.

He is setting up Workload Identity Federation (WIF), which swaps a Google identity token for a short-lived Claude API access token, and there is no switch to find. Google issues identity tokens automatically to any workload with an attached service account. On standard compute (Cloud Run, Cloud Functions, App Engine and Compute Engine), the only Google-side step is attaching a dedicated service account:

```bash
gcloud run deploy my-service \
  --service-account inference-worker@my-project.iam.gserviceaccount.com
```

Once the chatbot is deployed this way, the metadata server returns a signed token on demand. GKE differs slightly, because it needs Workload Identity enabled on the cluster for Google-signed tokens.